An empty `thinking` block, a content block whose `thinking` text is `""`, still has a job during tool use on the Claude Messages API: the next request requires it, so it must not be dropped. In the `claude-opus-5-6` weather example, the block returns unchanged, with its `signature`, and sits ahead of the `tool_use` block that holds the tool call.

```json
{
  "role": "assistant",
  "content": [
    { "type": "thinking", "thinking": "", "signature": "EosnCkYICxIMMb3L" },
    {
      "type": "tool_use",
      "id": "toolu_01T1x1fJ34qAmk2tNTrN7Up6",
      "name": "get_weather",
      "input": { "city": "San Francisco" }
    }
  ]
}
```